Whenever Kenji gets a ticket, he opens an editor and starts typing. Two days later he often discovers that the requirement meant something else, or that the project already had a pattern he should have followed. He wants something that slows him down at the right moments.

The Feature Dev plugin, from the Claude marketplace, is built for that habit. It is a structured workflow of 7 phases for building features systematically. Rather than jumping into code, it guides the user through understanding the existing codebase first, then clarifying the requirements, then designing the architecture thoughtfully. Quality reviews happen both before and after implementation. Kenji runs `/feature-dev` followed by the ticket's description, and the coding step comes only after the exploration, questions and design are done.